**Design note: per-model communication rules for a multi-model Claude agent**

Our agent calls tools through the Claude API and can be configured to run on several models. Because individual models differ in how much they say and how they format it, we keep a small shared prompt and attach an addition for each model.

The shared prompt asks for a recap. Claude's latest models might proceed to the next action after a tool call without describing the result, so every configuration includes: "After completing a task that involves tool use, provide a quick summary of the work you've done."

| Model | Behavior | Prompt change |
| --- | --- | --- |
| Claude Opus 5 | User-facing responses can run long by default; a lower effort setting doesn't reliably trim them | Ask directly for conciseness |
| Claude Fable 5.1 | Tends to give few progress updates in long tool-calling turns | Remove anything that holds updates back, then request them |
| Claude Fable 5.1 | Already formats sparingly | Drop the strict anti-Markdown prompt or use a shorter rule |
| Claude Fable 5.2 | Sometimes gives few updates over long runs of tool calls; might make the first call unannounced | Ask for an opening line and regular updates |
| Claude Sonnet 5.6 | Follows formatting instructions very closely | Remove rules against lists where lists are wanted |

The strict anti-Markdown prompt, a long instruction that favors prose over bullets and bold text, stays out of the shared layer on purpose. On some models it can suppress structure that the content needs. Our final summaries list changed files, so the Claude Sonnet 5.6 configuration carries no rule against lists, and the Claude Fable 5.1 configuration uses only a short formatting rule.